**A long day inside a very large repository**

Marek is migrating a sprawling monorepo and keeps Claude Code open for hours. He has been copying notes into a scratch file because he worries the conversation will outgrow what the model can hold at once, given how many files it reads.

Claude Code has a feature for this, called extended context: a context window of 1 million tokens. The context window is how much conversation and code the model can take in at one time, and the 1M size is intended for long sessions with large codebases. It is available only on models that support it.

Marek runs `/status` to see his current model. Fable models, Sonnet 5 and later, Haiku 5.5, and Opus 4.7 and later use the 1M window by default. Opus 4.6 and Sonnet 4.6 get it only through their `[1m]` variant, subject to his plan.